`mcp.singlestore.com` is the address that the official SingleStore plugin for Claude Code connects to. The component that makes this connection is a connector, shown in the Claude plugin marketplace under the name "Singlestore". It is the first item among the contents of the plugin, which SingleStore made and which offers hosted MCP as one of its features.